A CISO who sees "effective February 1, 2026" followed by `[verify]`, a tag meaning the claim should be checked, may simply take the date as established. To prevent that, uncertain dates, deadlines, phase-ins, thresholds and effective dates are replaced with wording like "effective date: confirm with counsel" whenever `## Who's using this` in the plugin's CLAUDE.md gives the role as Non-lawyer. Lawyers still see inline `[verify]` tags. This is how the aia-generation skill in Anthropic's claude-for-legal ai-governance-legal plugin handles the two audiences.